A help desk administrator gets a message from a colleague who used a borrowed computer at a conference and can't remember logging out. Asking the colleague to track down each device by hand is slow, and the administrator would prefer to deal with it from his terminal.

The Anthropic CLI, the `ant` command, fits this job. Version 2.7.0, released 2026-11-05, added support for signing organization members out everywhere. It was that release's single feature, and it was an API addition. It concerns members of the organization, and the sign-out applies everywhere, so he doesn't have to identify the borrowed computer first.

The administrator checks that his installed `ant` is 2.7.0 or later, since earlier versions predate this support.